# Self-test for engineers new to agent tokens

These questions concern self-hosted Claude Managed Agents, where the server signs a short-lived JWT (the agent token) naming an agent and sends it with MCP calls. Answer each one before reading on.

**1. Your editor offers no `auth` field on an MCP server entry in the TypeScript SDK. What now?**
The SDK includes neither `auth` nor `agent_token_header`. Supply the field as an extra field on the entry, or send the request as plain JSON. If the page for your SDK (Python, TypeScript, Go, Java, PHP or Ruby) demonstrates extra fields only at the top level, make `mcp_servers` itself the extra field and send the full list, token field included.

**2. Could a shell command in the session obtain the token from the server?**
The server gives it neither to the worker running shell and file tools nor to the model, whichever of the two fields is set.

**3. A tool error reads `[agent token removed]`. What happened?**
The MCP server repeated the token in its answer, and the Managed Agents server substituted that text.

**4. Does that substitution stop a hostile MCP server?**
No. Only a simple echo is caught. A token broken into fragments or re-encoded inside a tool result reaches the model, and it is visible to whoever can read the session's events, the worker among them.

**5. How do you recognize a passing run of `cma-server check-gateway`, the command that tests a gateway with valid and invalid tokens?**
After one line per request showing the gateway's answer, a line begins with `check-gateway: PASS` and the exit code is `0`. A failing run exits with `1` and explains the problem on a line beginning `check-gateway:`.